# Skill Chains in the Zoom Plugin's Webhooks Reference

The Zoom plugin, kept at `partner-built/zoom-plugin` in Anthropic's `knowledge-work-plugins` GitHub repository, is a Claude plugin for planning, building and debugging Zoom integrations. Its reference on webhook subscriptions describes a pattern that it calls skill chaining, in which REST API calls are combined with event-driven workflows. A webhook here is a real-time notification that Zoom sends to an application's endpoint when a subscribed event occurs.

According to the reference, webhooks are commonly paired with the Zoom REST API in such chains, and it names three of them.

**REST API → Webhooks.** The application creates a meeting and subscribes to events. This chain serves to track the meeting lifecycle, for which Zoom offers events such as `meeting.started` (the meeting begins) and `meeting.ended` (the meeting ends).

**Webhooks → REST API.** Here the order is reversed: an event is received first, and the application then fetches details. The use case given is downloading a recording on completion. The event `recording.completed` is triggered when a recording has been processed and is available.

**Users API → Webhooks.** The application creates a user and subscribes to user events, which supports user lifecycle tracking. User events include `user.created`, `user.updated`, `user.deleted`, `user.deactivated` and `user.activated`.

In two of the three chains, the name places an API call first and the webhooks second. Only the recording chain begins with an incoming webhook and follows it with an API request.